You look through the constants in Xcode and the Claude model you want isn't there. The beta Swift package Claude for Foundation Models can still use it, but stating what the model accepts becomes your job, since by design nothing infers capabilities from an ID. The example declares no sampling parameters and the effort levels low and high, with `auth` standing for your credential. The initializer is `ClaudeModel(id:capabilities:)`, and its result goes to `name:`.

```swift
ClaudeLanguageModel(
  name: ClaudeModel(
    id: "claude-experimental-x",
    capabilities: .init(samplingParams: false, effortLevels: [.low, .high])
  ),
  auth: auth
)
```